Priya, a data analyst, asks Claude Code to list every column in her company's warehouse as a Markdown table. The output ends early with a line saying that several hundred more rows are not shown, and she starts splitting her request into batches so that nothing gets lost.

The batches are unnecessary. Claude Code's terminal display caps any Markdown table with more than 200 rows: it renders the first 200 and then prints a `… N more rows not shown` line. The cap applies only to what appears on screen. The full table stays in the conversation, and running `/copy` copies every row, including the hidden ones.

When a table is too large to read comfortably in the terminal, Priya can ask Claude to write it to a file instead and read it there.